Three files in a Ruby garden-planning app each fetch the Claude API key through a small home-made config helper and then hand it to the client. The developer wonders whether the helper earns its place.

With the Anthropic Ruby SDK (Ruby 3.2.0 or higher), it does not have to exist. A client is built with `Anthropic::Client.new`, and the explicit form looks like this:

```ruby
anthropic = Anthropic::Client.new(
  api_key: ENV["ANTHROPIC_API_KEY"]
)
```

Reading the `ANTHROPIC_API_KEY` environment variable is already the default behavior, which means the `api_key` argument can be left out entirely:

```ruby
anthropic = Anthropic::Client.new
```

Both versions take the key from the same variable. The developer can set `ANTHROPIC_API_KEY` in the environment where the app runs, delete the helper, and use the short form in all three files.